**Q: My Zoom Video SDK Linux app fires callbacks twice after a user leaves and rejoins. I suspect I'm not removing listeners when they leave. Is that plausible?**

Yes, that matches a problem the Zoom plugin's Video SDK Linux preflight runbook warns about. The runbook, part of the partner-built Zoom plugin in Anthropic's knowledge-work-plugins repository, says to "Remove listeners to avoid duplicate callbacks on rejoin."

Its cleanup step also has you leave or end the session and release helper and client resources. After fixing teardown, you can confirm it with one of the runbook's quick probes: leave/rejoin should work without leaked listener or stream state.

The same step, "Confirm Cleanup + Upgrade Posture," covers upgrades as well. It says to re-check SDK version compatibility before deployment updates.